**My `ant` token expired over lunch, and I'm about to have Claude Code run more `ant` commands with its Bash sandbox enabled. Anything I should do first?**

Yes, run one `ant` command outside the sandbox. A call made inside Claude Code's Bash sandbox can't save a renewed OAuth token for the profile that `ant auth login` created, and you may then have to sign in to the Claude API again. Check the `expires` time in `ant auth status`. Once that time has passed, type this yourself in Claude Code before any sandboxed call:

```
! ant models list
```

The leading `!` runs the command outside the sandbox, where `ant` can save the renewed token.